Rosa, a cautious engineering lead, has two questions before running a setup command for a chat bot. Will she see what it intends to create before it acts, and how will the server find the things it creates?

The Slack × Claude Managed Agents quickstart (`managed-agents/slack` in anthropics/claude-quickstarts) uses this `ant` CLI command:

```bash
ant apply agents environments
```

It shows a plan first. Only once Rosa approves does it create the agent and its environment, and it records their IDs in `claude-lock.json`.

The bridge, which is the server connecting Slack to the agent that Anthropic runs, picks the IDs up from there. Its `src/resources.ts` reads the agent and environment IDs from `claude-lock.json`. Where that file has no entry, `src/resources.ts` falls back to `CLAUDE_*_ID`.